Whenever its chat listing call fails, a pharmacy software vendor's usage report stops and emails "service down" to the whole team. The latest alert followed a single 503 in the middle of a long run.

In the Compliance API for Claude Enterprise, a 503 from List chats or Get chat messages can mean that a chat's tags, the user-set labels such as a cost code, couldn't be read. The right response is to retry the request with backoff, waiting longer between attempts.

The reach of the failure depends on the endpoint. On List chats, one chat with unreadable tags fails the entire page of results, so none of that page's chats arrive. The report should repeat the same page request instead of moving past it or recording those chats as untagged, and alert the team only when its retries run out.